I assumed the Vibe.co plugin for Claude was read-only, basically a reporting dashboard you chat with. Is that the case?

It isn't read-only. Reporting is one part of the Vibe.co connection, but Claude can also build and edit campaigns and strategies on the streaming TV platform, and it can upload video creatives. For planning, Claude can browse TV inventory and search locations. It can also get answers from the Vibe help center when you have a question about the platform. Those capabilities sit alongside audience targeting in Vibe.co's Claude marketplace listing. New campaigns built this way are saved as drafts.